A product manager at a small software company is preparing a pitch to add AI features to her app. Her director wants one real example of a small company whose launch of such features drew new users quickly, with a number and a time frame attached.

She can cite Lex, an AI-powered writing platform that uses Claude. According to Anthropic's case study, Lex saw 25,000 new signups within 24 hours of launching its AI-powered features. The case study lists Lex as a small North American company, which fits the director's request.

To quote the figure accurately, she should keep three details together: the count is 25,000, it measures new signups, and the window is the first 24 hours after the AI-powered features launched. She should also attribute it to Anthropic's case study, where the number is reported.